Without Centralized Management, or without at least one organization on the Claude Enterprise plan, a parent organization can't get a key that reports its combined usage and cost. When both requirements are met, an owner or admin of the parent goes to https://admin.claude.com/api-keys and uses **Create key**. After naming the key, they select the scope that enables the parent-wide report: `read:analytics`.